**Workspace `scope` on an `APIKey` object**

The `scope` field of a Claude API `APIKey` object says where an API key belongs. For a key that belongs to one Workspace, it takes the form `{"type": "workspace", "workspace_id": "wrkspc_..."}`. The `workspace_id` is the Workspace's real ID, and this holds even when that Workspace is the organization's default Workspace.

```json
"scope": {
  "type": "workspace",
  "workspace_id": "wrkspc_01AbCdEfGhJkLmNpQrStUvWx"
}
```